Claude Platform on AWS supports `search_result` blocks, which pass your own text to Claude with a source and title, in the Messages API and also in Managed Agents. The other two AWS options are narrower for this feature. Amazon Bedrock lists search results for the Messages API only, and Amazon Bedrock (bedrock-runtime) does the same. All models are covered wherever the feature is listed on these three platforms.